**Dream status `pending` (Claude Dreams API, beta)**

`pending` is the status of a dream that is waiting to start. A dream, in the Claude API's beta Dreams API, is an asynchronous job that uses past sessions to produce a reorganized version of a memory store. While it is `pending`, the job hasn't read its inputs yet. Its `outputs` array, which later names the memory store holding the result, is empty, and every token count in `usage` is zero. The response to `POST /v1/dreams` has this status.

```json
{
  "status": "pending",
  "outputs": [],
  "usage": {
    "cache_creation_input_tokens": 0,
    "cache_read_input_tokens": 0,
    "input_tokens": 0,
    "output_tokens": 0
  }
}
```